Vybit Notifications is a plugin listed in the plugins section of the Claude marketplace on claude.com. It integrates Claude with the Vybit notification platform. The listing's one-line summary reads "Send push notifications with personalized sounds via the Vybit platform," and the page carries an "Add to Claude" link. With the integration in place, Claude can trigger push notifications that go out through Vybit with custom sounds.